`display_name` (`displayName` in the Java and PHP SDKs, `DisplayName` in C# and Go) labels a credential in a Claude Tag Bundle. The Claude Tag API, in beta for Claude Enterprise organizations only, requires it and sets three rules: the name stays on one line, it isn't blank, and the text `sk-ant-` doesn't appear in it. `Cloud Storage reports` is an example of a name that meets all three.